No separate relationship with a cloud provider is needed for an agency to begin using Claude through Anthropic's government offering, because the contract and the billing both stay with Anthropic. An agency that is a new customer asks for access at claude.com/solutions/government. Anthropic set out these terms on July 7, 2026 for the beta of Claude for Government.